**Can I present Claude Cowork's market size numbers as they are?**

*The deck looks polished and everything is cited. I'm tempted to send it straight on. Is there a check I should do first?*

Triangulate the estimates before you rely on them. Triangulating here means cross-checking the bottom-up calculations (figures built up from smaller components of the market) against analyst reports. If you asked Cowork for an Excel workbook with the calculations and methodology, use it to see how each figure was built, then compare the results with what analysts have published. The division of labor in a Cowork market sizing is that Claude surfaces the data and you decide what it means.